Forgetting to send a key to the Claude Compliance API usually does not produce a 401. Neither does sending a key that is neither a Compliance Access Key nor an Admin API key. Outside the organization settings and Security posture endpoints, both mistakes come back with status 404, in the case called "Request not authenticated". A 404 from the Compliance API can therefore point to missing or wrong-type credentials, while a key of one of the two named types that fails to authenticate gets 401 Unauthorized.